A financial advisor looks after many households, and after a volatile quarter she suspects that plenty of their accounts have wandered from their intended mix. Going through them one by one to see what to trade, and what the tax consequences might be, would take weeks.

Anthropic's wealth management plugin for Cowork addresses this work. Anthropic says it helps advisors analyze portfolios, identify drift and tax exposure, and generate rebalancing recommendations at scale. Drift here is the movement of a portfolio away from its intended allocation, and rebalancing brings it back. What Anthropic describes the plugin producing is recommendations. Wealth management is among the five Anthropic-built finance plugins available in the public finance plugin repository, and her firm can install it directly or customize it for its own workflows, terminology and needs.